Streaming from the Claude API delivers a response in pieces, yet a Go program often needs the whole message too. The Anthropic Go SDK handles the assembly: start from `anthropic.Message{}`, then pass each event from a `client.Messages.NewStreaming` stream to `message.Accumulate`, testing the error it gives back every time.

```go
message := anthropic.Message{}
for stream.Next() {
	if err := message.Accumulate(stream.Current()); err != nil {
		panic(err)
	}
}
if stream.Err() != nil {
	panic(stream.Err())
}
fmt.Printf("%+v\n", message.Content)
```